Polling for sessions pauses when the orchestrator in a Claude Code self-hosted environment (public beta, Team and Enterprise plans) has all of its `spawn-runner` hook slots occupied; it resumes once a slot frees up. How many slots exist is controlled by `--hook-concurrency`. From Claude Code v2.1.348, you can watch for this condition on the autoscaling process by comparing the number in use, `claude_code_self_hosted_orchestrator_spawn_hook_slots_busy`, with the number configured, `claude_code_self_hosted_orchestrator_spawn_hook_slots`.